**Q: I'm new to Claude and still working out where all the add-on things live. Am I right that the Plugins page handles more than plugins, and that I can use it without the desktop app?**

You're right on both counts. Anthropic's claude.com changelog describes the Plugins page in Claude as one page to find, add, and manage skills, connectors, and plugins, so all three kinds of additions are handled together despite the page's name. It is offered on the web as well as in the Claude desktop app. Whether you have it depends on your plan: when the page was announced, its rollout was beginning with Team plans, and Enterprise plans were due to follow in the coming weeks.